**What's the Go equivalent of the TypeScript trick where you push your own tool results and the Claude tool runner skips the function?**

Go has no equivalent. That trick is called a take-over: you inspect the yielded assistant message and send it along with a `tool_result` for every call. The Go SDK's tool runner (beta) does offer `AppendMessages`, but it neither takes over the loop nor stops the tool function.

On the Go runner, the approval gate belongs in the tool's handler. Decide there whether the call may proceed, and return a "user declined" result when it may not. The other route is a manual loop over the Messages API, which is the recommended approach for human-in-the-loop approval and conditional execution.